A research manager's team works with a model that required special approval under Claude Enterprise. The lab is moving to Claude Desktop on 3P, with inference on its own cloud account, and he doesn't know where to ask about carrying that approval over.

Help with access programs and restricted models comes from two places. The Verification Portal handles applications and linked cloud accounts: an organization that holds an access program grant links its cloud account there, turns on access, and allows for the lead time. The Anthropic account team handles limited-availability models and grants. If the cloud provider doesn't support the access program yet, the lab can keep Claude Enterprise seats for that work and reduce the organization's size instead of closing it.